A site reliability engineer named Hana is scripting bucket registration for a company that reaches Claude through Claude Platform on AWS. Her draft has an `Authorization: Bearer` line, but her shell holds AWS access keys and a session token, not an Anthropic API key.

She is calling Create External Storage (`POST /v1/organizations/external_storage`), the beta endpoint that registers a bucket in the organization's own cloud account. On Claude Platform on AWS, the curl request is authenticated with AWS SigV4 signing instead of a Bearer key. She replaces that line with four options:

```bash
--aws-sigv4 "aws:amz:$AWS_REGION:aws-external-anthropic" \
--user "$AWS_ACCESS_KEY_ID:$AWS_SECRET_ACCESS_KEY" \
-H "x-amz-security-token: $AWS_SESSION_TOKEN" \
-H "anthropic-workspace-id: $ANTHROPIC_AWS_WORKSPACE_ID"
```

These carry the signing region and service name, the key pair, the session token and the Workspace ID. The request goes to `https://aws-external-anthropic.$AWS_REGION.api.aws/v1/organizations/external_storage` and still needs `anthropic-beta: efs-2026-10-01`.